# Reviewing what you find in Claude for M365 browser storage

An IT technician inspecting the browser storage of the Claude for M365 add-in may find entries that look stale. Three common findings have documented explanations.

**Finding 1: notes in `claude-memory` after the user cleared their chats.**
This is expected, because deleting saved conversations does not touch memory notes. A note persists until it is deleted or the browser profile is wiped. The add-in has no setting for viewing or removing notes, but the user can ask Claude to forget something, and Claude can delete the note. When a note is saved, the Undo button in the chat notice removes it or brings back its earlier text.

**Finding 2: a record in `claude-office-inflight` with nothing running.**
Records here accompany tool calls. One is deleted when its call finishes, when the user stops Claude, begins a new chat, or opens a saved conversation, and temporarily while Claude awaits an answer or approval. A lingering record suggests that Office or the add-in closed or reloaded mid-call. It is deleted the next time an add-in using that store opens, provided more than 10 minutes have passed since the call began.

**Finding 3: per-pane records and local storage markers.**
These came from versions of December 3 to 7, 2026, which kept crash-detection data. Each open pane had a record in `claude-office-inflight` with a random ID, the Office app, load and update times, visibility, and current activity, including the name of a running tool call. Each closed pane left a marker holding only the random ID. Neither contained document, conversation, or account details. Current versions write neither and delete any they find whenever an add-in sharing the store opens.